# Lesson: job postings with no salary, extracted by Claude Sonnet 5.6

Suppose a Python service turns job postings into JSON records with structured outputs, the Claude API feature that makes a response follow a JSON schema. Many postings omit the pay.

**The schema.** If `salary` is a required string and the posting has none, Claude Sonnet 5.6 can make up a figure or fail to match the schema. A prompt line such as "return null if absent" is not sufficient. The schema has to permit it:

```json
"salary": { "anyOf": [{ "type": "string" }, { "type": "null" }] }
```

**The token limit.** A response can consume more output tokens than it returns. Set `max_tokens` to roughly double the output that you expect, counting thinking. For an estimate of 3,000 tokens, that means about 6,000.

**The gate.** Look at the stop reason before the content. JSON is usable only at `end_turn`, and tool calls run only at `tool_use`. Claude Sonnet 5.6 adds `schema_enforcement_failed` for rare mismatches, under both structured outputs and strict tool use. The Sonnet and Haiku models that you might migrate from, Claude Sonnet 5.5 included, don't send it, so the service needs a new branch that discards the response and retries with a cap. Amazon Bedrock reports the mismatch as an error instead.

**The parse.**

```python
import json

if response.stop_reason == "end_turn":
    texts = [b.text for b in response.content if b.type == "text"]
    record = json.loads(texts[-1])
    salary = record["salary"]
```

The index is `-1` because a prior `text` block may hold incomplete JSON. The value is fetched by name because Claude Sonnet 5.6 might order fields differently from the schema. Services that call `client.messages.parse()` in Python or TypeScript should catch the JSON error that it can raise.